Manual mode is a Claude Code permission mode whose config value is `default`. In it, Claude Code stops and asks you before most actions that edit files, run shell commands, or reach the network. On your computer, the only things it runs without a prompt are file reads inside your working directories and actions such as starting a subagent. It suits sensitive work and unfamiliar code best.